An insurance company runs claims-triage agents on its own servers and already sends all model traffic through one internal proxy. The platform engineer wants the agents' model calls to take that route too. A self-hosted Claude Managed Agents server supports this through a model gateway, a service of yours that receives the server's model calls. Set `inference.provider` to `gateway` first, because the `inference.gateway.*` and `inference.credentials.*` settings apply only with that provider.

Four settings then become required, and none has a default:

* `inference.gateway.url`: where model calls go.
* `inference.gateway.format`: the request format that the gateway accepts.
* `inference.gateway.model_map`: the translation from the model IDs that agents name to the gateway's IDs.
* `inference.credentials.supplier`: where the gateway's credential comes from.

The engineer has to supply all four, and the chosen supplier brings required settings of its own.